**Reading every result from a large memory store**

One response from the Claude API's beta List Memories endpoint holds a single page of items, so a large memory store takes several calls. Alongside the items comes a token such as `page_MjAyNS0wNS0xNFQwMDowMDowMFo=`, or `null` when the listing is finished. Sending the token back fetches the following page, and the opening call sends none. The token is found in the response field `next_page`, and the query parameter that receives it is `page`.